An internal service receiving calls from Claude needs two answers: did this request come from a Claude Code session in our self-hosted environment, and which user or service identity created that session? Anthropic signs a JSON Web Token (JWT) for each session to answer both, and delivers it in the `CLAUDE_CODE_SESSION_ACCESS_TOKEN` environment variable. Verification requires the runner to be registered directly, because sessions behind a self-hosted Agent Proxy are by default given a proxy-only token that your services cannot check. Self-hosted environments, which run cloud sessions on your infrastructure, are in public beta for Team and Enterprise plans.